# Look-alike Claude Code settings, told apart

Some Claude Code keys share a prefix but control unrelated things.

## `attribution` and `attributionProject`

`attribution` is about Git. It customizes what Claude Code adds to commits and pull requests, and it has three sub-keys:

- `attribution.commit` changes or hides the trailer on commits.
- `attribution.pr` changes or hides the attribution line in pull request descriptions.
- `attribution.sessionUrl` omits the claude.ai session link from cloud and Remote Control commits.

`attributionProject` is about usage reporting: it names the claude.ai Project your usage is reported under. Its companion, `attributionProjectPolicy`, sets an organization's default Project for usage reports and goes only in managed settings, the ones the organization deploys. `attribution` and `attributionProject` both go in any settings file.

## `agent`, `agentPushNotifEnabled` and `advisorModel`

`agent` starts sessions as a named subagent with that subagent's prompt, tools and model. Despite its name, `agentPushNotifEnabled` is a notification key, which lets Claude push a notification to your phone when it decides to. `advisorModel` picks the model that answers when Claude asks the advisor tool, a deprecated feature that turns off starting in January 2027. Any settings file accepts all three.

## `autoScrollEnabled` among the `auto` keys

The `auto` prefix appears on keys for memory, compaction and permissions, but `autoScrollEnabled` is an interface setting. It follows new output to the bottom in fullscreen rendering and can go in any settings file.